**Q: Exact shape of the tool result event for Managed Agents, please. Is `content` a plain string?**

In an async-tools client, where your program runs a custom tool in the background and reports later, `content` is sent as a list of blocks. The Claude Managed Agents (beta, header `managed-agents-2026-04-01`) event carries four fields:

```python
{
    "type": "user.custom_tool_result",
    "custom_tool_use_id": call_id,
    "content": [{"type": "text", "text": "Deployed to staging."}],
    "is_error": False,
}
```

`type` names the event. `custom_tool_use_id` is the `id` of the `agent.custom_tool_use` event that you are answering, stored here as `call_id`. `content` wraps the output in a text block. `is_error` is false for a success and true when the tool failed. In the Anthropic Python SDK, put this object in the `events` list of `client.beta.sessions.events.send(session_id, events=[...])`.